**Where the region goes when listing review notices on AWS**

On Claude Platform on AWS, the AWS region appears inside the hostname of a request for Anthropic's compliance review notices. A `GET` call to the path `/v1/compliance/review/notices` is addressed to a host built from the prefix `aws-external-anthropic`, then the region, then `api.aws`. With the region held in `$AWS_REGION`, the address reads:

```
https://aws-external-anthropic.$AWS_REGION.api.aws/v1/compliance/review/notices
```

This URL reaches List Review Notices, a beta endpoint of the Claude API.